Ask who ends up using the thing you built. Imagine a service that calls Claude in the background, shows results to outside users at no charge, and never lets them type a prompt. People outside the business still use it, so when the organization gets Enterprise Frontier Safeguards (in beta on Claude Platform), its answer in the Verification Portal at portal.anthropic.com is **Customer use**. The other label, **Internal use**, fits only when nobody beyond the company's own team uses Claude, as with staff getting help on code.